**Why some user settings don't carry into a resumed run**

When the TypeScript Claude Agent SDK resumes a session from a `SessionStore`, it runs the subprocess under a temporary config directory and copies your user `settings.json` into it. Some entries misbehave in such a directory, so the SDK drops them from the copy. The dropped entries are a `CLAUDE_CONFIG_DIR` value inside the file's `env` block, `enabledPlugins`, `extraKnownMarketplaces`, and that key's alias, `additionalMarketplaces`. The alias was left in place by versions before v0.3.232.